# How to Set Up a Self-Delegating Research Agent (Claude Managed Agents, Python SDK)

This recipe suits work that breaks into independent pieces, such as several sources to research or many records to process, and work where one piece involves enough reading to fill the context. For those shapes, a Managed Agents multiagent session beats one long single-threaded loop.

**1. Create the agent.** Give it a roster (the list of agents it may delegate to) containing only itself, and enable dynamic workflows. The `system` prompt needs a line saying when to start a workflow run, because a run copes with very many pieces, such as hundreds of documents, better than a roster does.

```python
agent = client.beta.agents.create(
    name="Research assistant",
    model="claude-opus-5-6",
    system="You are a research assistant. When a request splits into independent sub-questions, delegate each to a copy of yourself, one self-contained task per copy, then verify and combine their reports. When a request needs dozens of sources read, start a workflow run that reads them in parallel and combines the findings.",
    tools=[{"type": "agent_toolset_20260401",
            "default_config": {"permission_policy": {"type": "auto"}},
            "configs": [{"name": n, "enabled": True} for n in ("web_fetch", "web_search")]}],
    multiagent={"type": "multiagent_20261001",
                "subagents": {"type": "enabled", "predefined_agents": [{"type": "self"}]},
                "workflows": {"type": "enabled"}},
)
```

**2. Create one session**, where `env` is an environment created earlier.

```python
session = client.beta.sessions.create(
    agent=agent.id, environment_id=env.id, async_tools={"type": "enabled"},
    budget={"type": "limit", "max_list_cost": {"amount": "2500", "currency": "USD"}},
)
```

The budget amount is in cents, so `"2500"` caps the session at $25.00, workflow runs included.

**3. Read one stream.** The delegating agent, called the coordinator, receives delegation tools automatically and chooses when to use them, so there is no orchestration code to write. Headers need no attention either: the SDK adds the `managed-agents-2026-04-01` beta header to every `client.beta.agents.*` and `client.beta.sessions.*` call, and multiagent needs nothing further.